**A Compliance API request timed out halfway through my export. Is the cursor burned? Do I have to start over?**

You can carry on from where you were. A cursor or page token that came from a successfully returned page remains valid, and a failed request, whether a 5xx, a timeout, or a network error, does not advance your position. Send the same request again with the same cursor.

Order your writes carefully too: move to the next cursor only after storing the page that it points past. One caveat applies to longer pauses. Page tokens on the local session endpoints are an exception, and walks through those pages should finish within 24 hours.